A library's catalog-cleanup agent is due for a newer model. The developer, working in Python, has compared results on a copy of the agent and chosen `claude-opus-5-6` at medium effort. The agent's existing pin on where inference runs should stay.

With Claude Managed Agents (beta), she updates the agent definition through the Python SDK. Here `agent` is the agent object that she retrieved beforehand:

```python
updated_agent = client.beta.agents.update(
    agent.id,
    version=agent.version,
    model={
        "id": "claude-opus-5-6",
        "effort": "medium",
        "inference_geo": "us",
    },
)

print(updated_agent.model)
```

The call passes the retrieved agent's `version` and a `model` object. `effort` sets the effort level, and `inference_geo` pins where inference runs. Both values are choices, so another team would change or remove them. If the new model doesn't support a setting, the API returns a 400 error and leaves the agent unchanged.